A new operations lead at a design agency has inherited the admin duties from a colleague who left. Before changing anything, he wants to see which connectors his predecessor shut off, and which of those decisions were made most recently.

The call he needs is List Connector Request Blocks in Anthropic's beta organization API. A Connector Request Block is the organization's block on one directory connector, and this endpoint returns the organization's blocks:

```
GET /v1/organizations/connector_request_blocks
```

The list is ordered with the most recently set block first, so his predecessor's latest decisions appear at the top and older ones follow. The path takes no connector ID, because it covers the organization's blocks as a whole; the endpoints for getting, setting or deleting a single block add `{directory_connector_id}` to the same path.